Having inherited an Ankra organisation from a departed colleague, a systems administrator named Bram has two worries. He does not know who holds which access, and one deployment has been failing since yesterday.

The Ankra plugin for Claude has a slash command for each worry:

```
/ankra-harden
/ankra-triage
```

`/ankra-harden` runs a security pass over an Ankra organisation. It covers four areas: tokens, access grants, secrets and image findings. Since tokens and access grants are among them, it fits Bram's question about access.

`/ankra-triage` investigates a failing workload, deployment or Ankra operation and proposes the fix. Its stated outcome is a proposed fix, which Bram can then read and weigh. The two commands differ in scope: the first looks across the organisation, while the second concentrates on something that is failing.